Before she writes a parser for her admin dashboard, Lindiwe wants to know what comes back when she asks the Claude API which connectors her Claude Enterprise colleagues can't request in claude.ai. The beta List Connector Request Blocks endpoint, `GET /v1/organizations/connector_request_blocks`, returns two top-level fields: `data`, an array of `BetaConnectorRequestBlock` objects, and `next_page`, the token for fetching more. Every block has `type` (always `connector_request_block`), `created_at` and `directory_connector`.

```json
{
  "data": [
    {
      "created_at": "2019-12-27T18:11:19.117Z",
      "directory_connector": {
        "id": "id",
        "description": "description",
        "directory_url": "directory_url",
        "name": "name",
        "type": "directory_connector",
        "url": "url"
      },
      "type": "connector_request_block"
    }
  ],
  "next_page": "next_page"
}
```

Her calls must include `anthropic-beta: ce-connectors-2026-09-16`. The Connectors API serves only Claude Enterprise organizations, excluding those with HIPAA readiness enabled.